Three patterns tell Michael Carpenter's autonomous coding system that an agent has stopped making progress. An absence of file changes counts as idle. Alternating patterns count as oscillation. Three calls to one tool with identical input count as a stall. Carpenter, a Director of Product at Twilio, adopted this approach after his survey of other autonomous coding systems found none relying on fixed turn limits. The result is the stall detection in the Feature Factory, which he built with Claude Code.